An edit fails in a deployment-configuration assistant, although the line that Claude wanted to change looks right on screen. The developer finds that his code turned tabs into spaces before showing the file to Claude, so the text Claude quoted back is absent from the file on disk.

He is using the `str_replace` command of the Claude API's text editor tool (`str_replace_based_edit_tool`), which replaces the string in `old_str` with the string in `new_str`. The rule for `old_str` is an exact match, and whitespace and indentation count. A tab differs from four spaces. This request finds its target only if the file has four spaces before the word:

```json
{
  "command": "str_replace",
  "path": "deploy.yaml",
  "old_str": "    replicas: 2",
  "new_str": "    replicas: 3"
}
```

His repair is to keep the file's whitespace unchanged when answering Claude's `view` command, so the quoted text agrees with the file.